Executive audiences, cold outreach and social media get outcome-focused writing with benefits over features and no jargon, the Low setting in Tribe AI's Brand Voice plugin. For mixed audiences, product demos and mid-funnel content, the Medium setting explains industry terms when needed. Technical audiences, implementation proposals and API docs receive the High setting, with technical terminology, architecture details and specs. The plugin's brand-voice-enforcement skill calls this tone scale technical depth.